Three items make up the April watch list for the sample candle business Cascade Candle Co.: whether the slowdown after the Spring Collection launch stabilizes or continues, beeswax pricing with advice to lock in a rate if possible, and USD 2,800 in deposits on an unshipped wholesale order. None is a generic line like "keep an eye on expenses". Ending a profit-and-loss narrative with such a specific, actionable list is the standard described in the P&L narrative example from the month-end-prep skill in Anthropic's Small Business plugin.